Drawing on an old earnings call remembered from training data, rather than running a search for the company's most recent earnings, can leave an earnings update built on outdated material. This error is labeled a "COMMON MISTAKE" by earnings-analysis, the equity research skill in the earnings-reviewer plugin of Anthropic's GitHub repository anthropics/financial-services, which directs Claude to look up the latest results.